While scrolling a finance newsletter, a nurse sees an ad for a fund aimed at ordinary savers. It concedes that she cannot buy into Anthropic herself, then promises that the fund can get her exposure if she puts her money with them. The frankness of the first half makes the second half sound credible.

Anthropic is aware of funds that market themselves this way, often with wording like "You can't invest in Anthropic directly, but invest with us and we'll get access for you." Investment funds claiming such indirect access are most likely relying on mechanisms that attempt to circumvent Anthropic's transfer restrictions, the bylaw rules that void any transfer of stock, or of an interest in it, lacking approval from Anthropic's Board of Directors. The nurse should read the pitch as a sign of an attempted workaround.